**Captured on Bedrock or Vertex AI: use the account's client**

Request bodies logged from an Amazon Bedrock or Google Cloud Vertex AI deployment have to be tested with the client that the account already uses there. Its responses carry `input_transformations`, the array that reports dropped thinking blocks, and that array is what to inspect. The reason is that Anthropic's Python probe for preserved thinking on models such as Claude Sonnet 5.5, `drop_block_probe.py`, is first-party only and cannot replay captures from either platform.